Viktor's log-analysis agent works on small inputs but crashes with `CLIJSONDecodeError` on his largest jobs. He has been splitting the work into pieces by hand to avoid the error.

One cause is a size limit in the Python Agent SDK. The `max_buffer_size` field of `ClaudeAgentOptions` is the longest single message the SDK accepts from the Claude Code CLI, measured in characters. Its type is `int | None`, and the default `None` uses 1,048,576. A longer message raises `CLIJSONDecodeError`. If an oversized message is behind the crash, Viktor raises the limit:

```python
from claude_agent_sdk import ClaudeAgentOptions

options = ClaudeAgentOptions(
    max_buffer_size=4 * 1_048_576,  # 4,194,304 characters
)
```

The limit applies to each message separately, so the number to choose depends on the longest single message, not on the length of the whole conversation.